A message about auto mode that stays on the new-conversation screen of the Claude Code VS Code extension goes away when you dismiss it. In a terminal, the equivalent message is printed a single time at the top of the session. Both are the notice that Claude Code displays when its built-in default permission mode puts one of your sessions in auto mode for the first time.